**"Queues live on disk" (Claude Code Migration Kit)**

"Queues live on disk" is a standing rule in the CLAUDE.md of Anthropic's Claude Code Migration Kit, a kit for language migrations with Claude Code. It defines when a unit of work is finished: its output file must exist at the path that the naming rules dictate. An orchestrator remembering that the unit was handled never counts. If Claude notices that it is tracking state in the conversation, the rule tells it to stop and write a manifest instead, and it points to this script:

```
scripts/queue_runner.mjs
```